The operations dashboard at a freight brokerage shows a badge for each batch of shipping documents that a Claude Managed Agents (beta) session is processing. After a reconnect, the developer can tell which batches are unfinished, and now wants each badge to read "active" or "idle".

Each batch is a dynamic workflow run, a multi-piece job that the agent starts within its session. Listing the session's events with `types[]` set to `workflow_run.created` and `workflow_run.status_ended` finds the open runs. Adding `workflow_run.status_running` and `workflow_run.status_idle` to that filter supplies their state: an open run's newest status event, once it has one, says running or idle.

The badge should not promise more than that. A `workflow_run.status_running` event doesn't mean that a thread is at work, and a run paused after an interrupt might still show as running. A run with no status event yet has neither label to display.